**Capping how often a paused Claude turn is resumed**

Resuming a turn that the Claude API paused server-side is itself a repeated action, so it deserves a limit just as the tool loop has one. The Claude Cookbook zoom-tool notebook of November 22, 2025 allows five passes in total. On every pass it builds a fresh `client.beta.messages.tool_runner` from the Anthropic Python SDK, steps through its messages, and then tests the final one:

```python
final = runner.until_done()
if final.stop_reason != "pause_turn":
    break
```

Any stop reason other than `pause_turn` ends the repetition. The statement that sets the bound is `for _reentry in range(5):`.